**I approved my MCP server when I installed it. Is there any reason to look at its tools, then or afterwards?**

There is. If you run local Model Context Protocol (MCP) servers on your own machine, skim the tool descriptions of each one, which is the text a server supplies to describe the tools it offers. You should also use a client, the host application that launches the server, that re-prompts you when a tool definition changes. The two habits cover different moments: skimming shows you what the server's tools say now, and the re-prompt brings a changed definition back in front of you. Both belong with the other checks for a personal machine, including pinned versions, isolation and narrowly scoped credentials.